`mcp-tunnel` is the install name that Helm maintenance commands for a Claude Enterprise MCP tunnel use, together with `values.yaml`, unless a step says otherwise. If your install has another name, put it in place of `mcp-tunnel` in each step and command. Installs managed by Argo CD or `kubectl apply`, Kustomize included, follow the Helm instructions wherever their tool has none of its own.